Finding a Claude Message Batch whose ID was never saved means walking through the existing batches, each one a set of asynchronous Messages API requests. In Go, the walk is a loop that advances with `Next()` and inspects one batch at a time through `Current()`. The Claude Go SDK supplies that iterator from `ListAutoPaging` on `client.Messages.Batches`.

```go
iter := client.Messages.Batches.ListAutoPaging(ctx, anthropic.MessageBatchListParams{Limit: anthropic.Int(20)})
for iter.Next() {
    b := iter.Current()
    fmt.Println(b.ID, b.ProcessingStatus)
}
if err := iter.Err(); err != nil {
    log.Fatal(err)
}
```